**Having Claude handle failing checks and review comments**

After a pull request is opened, CI failures and reviewer feedback keep arriving and someone has to answer them. Claude Code can take on that monitoring in the cloud, reacting to both kinds of activity without being prompted each time. The feature is called auto-fix. It works only on a repository where the Claude GitHub App has been installed, and the app's install page is https://github.com/apps/claude.